# Decision guide: Zoom authentication for a meetings app

The answers here come from the authentication-flows guide in the rest-api skill of the partner-built Zoom plugin, part of Anthropic's knowledge-work-plugins GitHub repository.

**Will the app act on behalf of individual Zoom users?** The guide assigns that job to User OAuth, its name for the Authorization Code flow.

**Is it backend automation with no user interaction?** The guide recommends Server-to-Server OAuth for backend work.

**Does the integration still rely on a JWT app?** That app type on Zoom Marketplace is deprecated, and the guide gives a five-step way off it. First create a Server-to-Server OAuth app, and then request the same scopes. Third, put the OAuth token endpoint in place of JWT token generation. After that, test all endpoints, and finish by deleting the JWT app.

**Does the code use JWT token signatures somewhere else, such as the Zoom Video SDK?** Those signatures are not affected by the deprecation of the JWT app type.

**Which meeting scope fits?** A scope is a named permission that the app requests, and the guide lists three common ones for meetings:

- To read meeting data, the scope is `meeting:read`.
- Creating or updating meetings takes `meeting:write`.
- Creating or updating any user's meetings takes `meeting:write:admin`.

An app that only shows meeting data therefore matches `meeting:read`, while a scheduler that creates meetings for any user matches `meeting:write:admin`.